A history takeover in the Claude SDK tool runner (beta) shifts one duty from the runner to you. Normally this helper appends each tool-calling assistant message and its tool results on its own. In an iteration where your loop body modifies the runner's messages, it appends neither. Keeping the conversation valid is then your job. If the turn should remain part of the conversation, add two things yourself: the assistant message and a tool result.